**How to accept partial data from a tool-using agent (Claude Agent SDK, Python)**

Some tasks have facts the agent may be unable to find. Listing TODO comments with their authors is one, since git blame information might be missing for some files. These steps produce schema-shaped output anyway.

1. **Declare every field, but require only the dependable ones.** A property becomes optional when its name is absent from `required`. Here that applies to `author` and `date`.
2. **Pass the schema through `output_format`** on `ClaudeAgentOptions`, with `"type": "json_schema"`.
3. **Describe the task and leave tool choice to the agent.** It decides which tools to call over several steps and folds the results into one response matching the schema.
4. **Read only a clean result:** a `ResultMessage` whose `is_error` is false and whose `structured_output` is set.
5. **Test optional keys before indexing.** The agent leaves out what it could not fill, so `if "author" in todo:` precedes any use.

```python
import asyncio
from claude_agent_sdk import query, ClaudeAgentOptions, ResultMessage

todo_schema = {
    "type": "object",
    "properties": {
        "todos": {
            "type": "array",
            "items": {
                "type": "object",
                "properties": {
                    "text": {"type": "string"},
                    "file": {"type": "string"},
                    "line": {"type": "number"},
                    "author": {"type": "string"},
                    "date": {"type": "string"},
                },
                "required": ["text", "file", "line"],
            },
        },
        "total_count": {"type": "number"},
    },
    "required": ["todos", "total_count"],
}


async def main():
    try:
        async for message in query(
            prompt="Find all TODO comments in this codebase and identify who added them",
            options=ClaudeAgentOptions(
                output_format={"type": "json_schema", "schema": todo_schema}
            ),
        ):
            if (
                isinstance(message, ResultMessage)
                and not message.is_error
                and message.structured_output
            ):
                for todo in message.structured_output["todos"]:
                    print(f"{todo['file']}:{todo['line']} - {todo['text']}")
                    if "author" in todo:
                        print(f"  Added by {todo['author']} on {todo['date']}")
    except Exception as error:
        print(f"Session ended with an error: {error}")


asyncio.run(main())
```

The `try`/`except` is there because a single-shot `query()` raises once it has yielded an error result.